**Q: Why does `zoom_size` in the Claude Cookbook zoom tool multiply by 10,000? Looks like a bug.**

It is deliberate. In this Python recipe, `zoom_size()` picks the size to which a cropped region gets enlarged before it is returned to Claude:

```python
def zoom_size(width: int, height: int) -> tuple[int, int]:
    return resized_size(width * 10_000, height * 10_000)
```

The helper `resized_size()` only shrinks. It returns a size unchanged when it fits the model's edge and visual-token limits, and searches for the largest aspect-preserving fit when it is over them. A small crop passed in directly would therefore come back the same size. Multiplying both sides by 10,000 keeps the aspect ratio and pushes the size far past the limits, so the search comes back down to the largest size allowed. With the high-resolution-tier limits, a 1325x233 crop becomes 2576x453.